**`response.usage`, summed over a turn (Claude API, Python SDK)**

`response.usage` covers a single request, while one turn of a tool-using agent can take several. Per-turn thinking cost therefore comes from adding `output_tokens` and `output_tokens_details.thinking_tokens` across all of them. Both counters start at zero for each question, and `thinking_tokens` is read only if the details object exists.

```python
output = thinking = 0
while True:
    response = send()  # wraps client.messages.create
    output += response.usage.output_tokens
    if details := response.usage.output_tokens_details:
        thinking += details.thinking_tokens
    messages.append({"role": "assistant", "content": response.content})
    if response.stop_reason != "tool_use":
        break
    ...  # return tool results
```